A sales enablement lead has built a workflow that teaches Claude how to write proposals. She has been sending it to account executives one by one and wants to reach the whole regional team at once.

Sharing a skill with a group fits this need. A skill is a package of specialized knowledge and workflows for Claude, and a separate toggle governs whether it can be shared with groups. That toggle exists on Enterprise plans only, so a Team organization doesn't have it. It is also off by default, which means an Enterprise owner has to turn it on in Organization settings > Skills.

Two more conditions apply. If the organization uses custom roles, her role needs the Share skills with groups capability. For the regional group to appear as a choice, an owner must turn on its Share resources with this group visibility setting.